**A reference document as the validator in an Agent Skill**

In an Agent Skill, the "validator" is whatever the agent checks its work against inside a validation loop, the cycle of doing work, checking it, fixing issues and repeating until it passes. That validator does not have to be a script. A reference document can fill the role too. In that case the skill instructs the agent to compare its work with the reference before finalizing it.